To preview the size of a retry, a subtitle-editing tool sends the exact retry body to token counting first. Since refusal retries were added, that preview call fails. The developer also searches for a way to ask the API whether a saved token is still alive.

Both problems concern the token from fallback credit, the Claude Platform beta for retrying a refused request on another model without paying for caching twice. Token counting rejects the `fallback_credit_token` field, so the preview must strip it and leave it only on the real retry.

A status check doesn't exist. No endpoint reads a token, and none revokes one. Outside message threads, the token is stateless, and the API stores nothing about it. The tool can record the time of the refusal itself, because the token lasts 5 minutes from that moment.